**Q: Vault exists, OAuth tokens in hand. What does the Java call to save them for a Claude Managed Agents MCP server look like?**

Build a `CredentialCreateParams` with a `displayName` and an `auth` value, then pass it with the vault's ID to the beta `credentials().create` method of the Anthropic Java SDK. For MCP OAuth, `auth` is a `BetaManagedAgentsMcpOAuthCreateParams` holding the server URL, access token, expiry and refresh settings.

```java
var params = CredentialCreateParams.builder()
    .displayName("Alice's Slack")
    .auth(BetaManagedAgentsMcpOAuthCreateParams.builder()
        .mcpServerUrl("https://mcp.slack.com/mcp")
        .accessToken("xoxp-...")
        .expiresAt(OffsetDateTime.parse("2026-04-15T00:00:00Z"))
        .refresh(refresh)
        .build())
    .build();

var credential = client.beta().vaults().credentials().create(vault.id(), params);
```

The `refresh` variable is a `BetaManagedAgentsMcpOAuthRefreshParams` with the token endpoint, client ID, scope, refresh token and client secret. Save `credential.id()`, which you need to update the credential later.